**Claude for Outlook's setup screen says "This Outlook client doesn't support Microsoft Graph sign-in". I assume my admin just needs to approve it?**

Approval will not help here. The limit is in the Outlook client itself, which cannot use triage, search, or free/busy lookups. To get those features, update Outlook to a current Microsoft 365 subscription version, or use Outlook on the web.

Reading and drafting on the open email still work in this client, so you can select "Continue without mailbox access" and keep going. The exception is an organization that requires a sensitivity label check. In that case the message appears on a screen titled "Can't check this email's label", and you must update Outlook or switch to Outlook on the web to use Claude on that email.